**Somebody edited our Office agents telemetry export. Can I get the endpoint URL they entered out of the Compliance API feed?**

No, the export endpoint is never included in the record. What `GET /v1/compliance/activities` gives you is an activity of type `org_office_agents_otlp_settings_updated`, which states that the organization's OpenTelemetry monitoring export settings for Office agents were updated. From it you can read the `actor` and an optional `new_otlp_protocol` field, which is a string or null. If the edit touched the endpoint, `otlp_endpoint_change` tells you whether it was set, changed or cleared, without revealing the value.

```
GET /v1/compliance/activities?activity_types[]=org_office_agents_otlp_settings_updated
```